Delete project, a Compliance API endpoint for Claude Enterprise organizations, leaves the Cowork scheduled tasks in a classic project (a project that bundles chats) in place. No other Compliance API endpoint deletes those tasks either. The user who owns a scheduled task can delete it in claude.ai.